`v6.7.5.33005` is the version of the local Zoom iOS Meeting SDK package that the Zoom plugin lists under its observed versions. Alongside that number, the documentation baseline is given as the iOS Meeting SDK docs tree as captured at crawl time. Both entries appear in `versioning-and-compatibility.md`, the iOS reference file of the plugin's Meeting SDK skill. The plugin is partner-built and lives in the anthropics/knowledge-work-plugins repository.